Code that matches the text "Failed to rewind: " in error strings from the Claude Agent SDK for TypeScript no longer finds it from release 0.3.337 on. That version dropped the prefix and left only the reason for the failure. The method whose error was shortened this way is `rewindFiles()`.